Product managers at a kitchen appliance maker dictate notes to Claude and drop plain text spec files into chats. None of it appears among the uploads that the developer's server reviews, and a colleague suggests screening files only to simplify the setup.

That would leave this material unseen. File checks (Inference hooks, beta for Claude Enterprise) let an organization's AI security server allow or deny claude.ai uploads, but voice text, pasted text, and plain text or code files that the app sends as text with the message get no file check. The app usually handles such files this way in the unified Claude experience. Only a prompt check can see the text, so **Check prompts and tool calls** should stay on.

The prompt check has limits too. The text can be stored before the server answers, and of a long text the check might see only part, or nothing.